Yuki, a graduate student, opens Claude Code, sends one message with her thesis material, and is refused at once. A single-exchange conversation cannot be compacted, because there are no earlier turns to summarize, so the `Prompt is too long` message tells her what to cut.

When the API reports token counts, the message gives the request size and limit. If it says `this conversation's own content is most of it`, she should start with smaller files or less pasted text. If it says `the rest is system prompt, tool definitions, and attachment content`, she should reduce attached files or tools, or start with less context.

When the API reports no token counts, the message either quotes the provider's error after `the provider said:` or says the request size comes mostly from system prompt, tool definitions, or attachments.